Each way of authenticating Claude Desktop on 3P to Microsoft Foundry has its own option in the in-app configuration window. An organization sharing the resource's key picks **Static API key**, and one whose users sign in with Entra ID inside the app picks **Interactive sign-in**. Where existing tooling obtains the credential through a credential helper, the option is **Helper script**. All three are values of the **Credential kind** field in the **Foundry credentials** card.